**No push reminder in a scratch folder**

Kenji tests his new end-of-turn push reminder in a freshly initialized local repository. He leaves a file uncommitted, Claude finishes, and nothing happens. He suspects a broken install.

The silence can be the intended behavior. The reference Stop hook for Claude Code self-hosted sessions (self-hosted environments are in public beta on Team and Enterprise plans) runs when Claude finishes responding and inspects the directory named by `$CLAUDE_PROJECT_DIR`. It exits without output in two cases: the directory isn't a git repository, or the repository has no remote.

```sh
d="$CLAUDE_PROJECT_DIR"
git -C "$d" rev-parse --git-dir >/dev/null 2>&1 || exit 0
[ -z "$(git -C "$d" remote 2>/dev/null)" ] && exit 0
```

Kenji's repository has no remote, so a request to push could never be satisfied. He should test in a checkout that has one. For sessions with several repositories, he should also check which directory `$CLAUDE_PROJECT_DIR` names.